A file's details, its Microsoft sensitivity label, or its content can each serve as the basis for allowing or denying an upload in claude.ai. The organization's endpoint makes that choice before the file is stored by Claude. Anthropic announced this on December 4, 2026, for files uploaded in chats and classic projects, as the beta feature named file checks for Inference hooks.